To save typing, a courier company built a small form: paste a Claude project link, and the tool takes the last part of the address as the project's ID and applies a depot label. For classic projects it always fails, and the error has no cause code to look up.

The form calls Claude Platform's Admin API for project tags, which is in beta and needs the header `ce-project-tags-2026-10-09`. Its endpoints expect IDs that carry a prefix. An ID lacking an expected prefix returns a `400` error with no error code, and the ID in a classic project's URL is such an ID.

The form should stop deriving IDs from classic project links and supply an ID with a prefix that the endpoint expects. When a `400` arrives without a code, the ID belongs on the checklist next to malformed input and exceeded limits.